**Should expected answers always appear next to grades?**

*On a results page for a Claude Platform eval hillclimb, I figure the expected answer belongs beside every grade, no exceptions. Correct?*

That is the default, with one exception. Wherever the page shows a grade, place two things beside it: what the case expects, and the grader's reasoning. The exception depends on file access. The page lives in the flow directory, the folder holding the eval run's files, and if the app under test can read that directory, the expected answers must be left off the page. Check what your app can reach before you build. The held-out rule also still applies: a judge explanation for a test-split case is linked, never quoted or embedded.